**Opening an invoice for a Claude Pro, Max, or Ultra plan**

A freelance translator is closing her books for the quarter. She has been taking screenshots of her bank statement as proof of her Claude Pro payments, and her accountant wants the actual documents.

Because she purchased the plan on the web, Claude lists her invoices in its billing settings. The same steps apply to web-purchased Pro, Max, and Ultra plans:

1. Click your initials or name in the lower left corner and select "Settings" from the menu.
2. Go to Settings > Billing.
3. Find the Invoices section.
4. Click the "View" button next to the invoice to open.

Subscribers who signed up through Claude for iOS or Claude for Android manage receipts through their Apple App Store or Google Play account instead.